One call out of thousands went wrong in a pharmacy-shelf labeling tool, and its developer is drafting a message to support: "It happened around 3 p.m., on a long product name." That description could match dozens of calls.

The Claude API includes a `request-id` header in its responses. Its value is a globally unique identifier for that request:

```
request-id: req_018EeWyXxfu5pfWkrYcMdjWG
```

When contacting support about a specific Claude API request, include this value, because it names exactly one request where a time of day does not. The identifier arrives in the response headers, so the labeling tool should read `request-id` from each response and write it to the log beside the label job. The developer can then look up the failed job and paste the `req_...` value into the message.